**Worked example: a test suite that takes eight minutes on Claude Opus 5.6**

Suppose a coding agent built on the Claude API with Claude Opus 5.6 runs a test suite that lasts eight minutes. This model can spend a long time on tests, builds, and scripts, and a run of this length crosses two thresholds.

*The 15-second threshold.* Any command that exceeds 15 seconds qualifies for a slow-command reminder, which the application sends as a system message. The cap is one reminder per minute, and every reminder stays in the conversation history. This Python helper holds the timing rule:

```python
def should_remind(command_seconds, seconds_since_last_reminder):
    return command_seconds > 15 and seconds_since_last_reminder >= 60
```

The reminder asks the model to divide the suite into parts that don't depend on each other and launch them together in a single tool call, while running every test and check as often as before. Scripts written to check or measure something should end in roughly a minute, unless a reliable answer needs more time. Shortcuts that could overload the computer, damage the project, or weaken the results are ruled out. The model is told to inspect anything it didn't create before deleting it, and to ask first when the contents include something the user never mentioned. Normal authorization requests continue, and so does the work if the user asked it to keep going.

Anthropic measured about 15 percent less average time with this approach, at similar quality and slightly higher cost. The same words in the system prompt saved only about 8 percent.

*The 5-minute threshold.* Eight minutes also outlasts the prompt cache's default 5 minutes, so the cache can expire during the run. Claude Opus 5.6 can be more likely to start such long commands, and the 1-hour cache duration covers them.